"I can't login" is the option in Anthropic's Help Center messenger for people who cannot access their Claude account. To reach it, click the message icon in the lower right corner of the Help Center, start a conversation and select "I can't login." Through this route, Anthropic can still help with three things: account deletion, data exports and subscription support.